**The fallback fix: same folder, same values**

`terraform apply` and the Claude Console's **Test setup** button can both fail during Google Cloud customer-owned storage setup for Enterprise Frontier Safeguards (beta). If the failure has no specific fix of its own, repeat the apply from the same folder with unchanged values, for example:

```bash
terraform apply \
  -var "project_id=acme-claude-storage" \
  -var "project_number=123456789012" \
  -var "organization_id=8a3f2c1e-5b7d-4e9a-a1c6-2f4e8d0b7c35" \
  -var "bucket_name=acme-claude-retention" \
  -var "region=us-east5"
```

A new project where Google Cloud refuses a grant or the bucket needs a 10-minute wait first.